**Stopping an action when its hook breaks**

If a broken hook callback should halt the action it guards, the Claude Agent SDK's default won't do, because most events let the action proceed after a failure. The fix goes on the matcher that registers the callback: `onFailure: "block"` for TypeScript and `on_failure="block"` for Python. Minimum versions are v0.3.317 of the TypeScript Agent SDK and v0.2.177 of the Python Agent SDK. Blocking isn't guaranteed on `PostToolUse`, `PermissionRequest`, `Stop`, `SubagentStop`, `TaskCompleted` or `TeammateIdle`.

```typescript
// checkPolicy is your own callback
PreToolUse: [{ matcher: "Bash", hooks: [checkPolicy], onFailure: "block" }]
```